**`order_by`, `order` and `limit` for Claude Academy enrollments**

These optional parameters shape the results of the Admin API endpoint that lists Claude Academy enrollments. `order_by` picks the sort field, `created_at` (the default) or `updated_at`. `order` picks the direction, `desc` (the default) or `asc`. `limit` sets how many enrollments a page holds, from 1 to 1,000, with a default of 20.

```http
GET /v1/organizations/academy/enrollments?order_by=updated_at&order=asc&limit=1000
```